# Peer Review of a Migration Write-Up

A colleague submitted this summary after changing a Claude API harness for Claude Mythos 5.1, a model with preserved thinking. There, replayed `thinking` blocks must match the `system` prompt, `tools` and messages that produced them, and `drop_block` discards mismatched reasoning instead of failing the request.

> "Old score and new score are attached, averaged over all traffic. The fixed harness still logs some entries, so the migration failed."

**Comment 1: the baseline is unverified.** Reusing the eval's existing score for Arm 1, the unchanged harness, is correct, and no new run is called for. The write-up never says whether those earlier runs hit 400s from the prefix check. Please confirm, because the score counts as a clean baseline only when they hit none.

**Comment 2: the entries are lumped together.** Two checks exist. The prefix check compares the conversation you sent with the block's record. A separate model check decides whether the current model can read the block at all, which matters when models are switched mid-conversation. In Arm 3, the fixed harness run with `drop_block`, model-check entries get their own count. Split them out before declaring failure.

**Comment 3: state the actual target.** Arm 3 passes with zero `prefix_binding_mismatch` entries on the test slice and a score that differs from Arm 1 by no more than noise.

**Comment 4: the table is incomplete.** Arm 2, the unfixed harness with `drop_block`, is missing. Give every traffic class its own row in this layout:

| Traffic class | Arm 1 score | Arm 2 score | Arm 3 score | Token usage | Arm 2 drops | Arm 3 drops |
|---|---|---|---|---|---|---|
| (one row per class) | | | | | | |